# Decision guide: query or be notified when Anthropic restricts an end customer?

A writing-tools company serves many businesses from one Claude API organization. It wants its support staff to know when Anthropic acts against one of those businesses. Both available approaches rest on the same foundation.

**The foundation: user profiles.** Launched on October 20, 2026, user profiles let a developer tell Anthropic which end customer each API request is for. For an operator of a platform or gateway, or a reseller of API access, a safety enforcement action can then apply to one end customer instead of the whole organization. The endpoints are under `/v1/user_profiles`, and the SDK and the `ant` CLI support them.

**Query when the question is about current state.** On October 21, 2026, profiles gained two fields, `enforcement_status` and `enforcement_actions`, which show whether Anthropic has restricted or banned that customer. A support agent handling one ticket reads those fields on one profile. A morning report lists profiles with the `enforcement_status[]` filter, added the same day, to find every profile with an open restriction or ban.

**Be notified when the question is about change.** Organization webhooks joined the Admin API on October 20, 2026. The `/v1/organizations/webhooks` endpoints register a webhook endpoint, an address that receives events, for two event types:

1. Anthropic restricts or bans one of the organization's user profiles.
2. The restriction or ban ends.

**What tips the choice.** Organization webhooks were released in beta with the `webhooks-2026-10-07` beta header, and access had to be requested from the Anthropic account team. A company without that access can run the filtered list on a schedule. One that has it can react to events and keep the list for checking its records.